**Q: For each kind of requirement, where does Claude for Manufacturing's ncr-writeup skill say it lives, and how precisely do I have to point to it?**

The skill pairs each of its four requirement sources with a location and a locator, meaning the pointer to the exact place inside the document.

- A customer drawing lives in the M365 document library and needs the page, view or datum, and the feature.
- An internal specification lives in M365 controlled documents and needs a section number.
- A standard clause comes from the standards the plant is certified to, captured in `## Plant context`, and needs a clause number such as AS9100 8.5.1.
- A customer purchase-order requirement lives in the ERP or the PO document and needs the flowed-down line.